**Maintainer responsibilities (SEP-2148)**

Maintainers of the Model Context Protocol (MCP), under SEP-2148 (MCP Contributor Ladder, Final, created 2026-01-15), own the health of their area, including test stability and documentation currency. They handle release processes and milestone planning for their scope and give timely review of escalated decisions. They participate actively in governance discussions and on GitHub issues and Discord, and they mentor Members and develop future Maintainers. Their outward-facing duties are representing MCP externally when appropriate, engaging with the area's ecosystem and stakeholders, and making sure proposals that reach Core Maintainers are refined, well-considered and account for ecosystem-wide impact.